Before asking Claude to test an iOS app in a simulator from the desktop app, check where the session is running. It has to be a Claude Desktop session on your own Mac, for example a local session. That condition is what lets Claude work with the iOS Simulator pane, the public beta feature of Claude Code Desktop on macOS that streams the simulated device's screen beside your conversation.